**My agent went back to its old model after `terraform apply`**

*I upgraded a Claude Managed Agents agent with an API call and it worked. Then we ran `terraform apply` and the previous model returned. What happened?*

The agent's Terraform resource still named the old model. When the Terraform provider manages a Claude Managed Agents (beta) agent and the new model isn't in that resource, the next `terraform apply` changes the model back.

Edit the agent's resource so that it holds the new `model` object, meaning the new model's ID together with the settings you chose, such as `effort` or an `inference_geo` pin. Include all the settings you want to preserve, because an update to a new model resets those it leaves out.